Which law firms and legal departments were pulling ahead in 2026? In Anthropic's view, it was those that had embedded agentic AI into the way their lawyers actually practice, at a time when more complex matters and client expectations of faster turnaround were making the work harder. Anthropic made this argument on May 15, 2026, in its article "Deploying Claude across the legal industry."